**Why problem choice comes first: the reasoning behind the scientific-problem-selection skill**

The scientific-problem-selection skill belongs to the Bio-Research plugin in Anthropic's knowledge-work-plugins GitHub repository. It is a conversational framework for choosing research problems, based on Fischbach and Walsh's "Problem choice and decision trees in science and engineering" (Cell, 2024).

Its central insight is written as an inequality: "Problem Choice >> Execution Quality". The skill argues that a mediocre problem produces incremental impact even when it is executed brilliantly, whereas an important problem produces substantial impact when the execution is good.

Scientists' habits, in the skill's account, do not match this priority. Under the name "Time Paradox", it observes that scientists typically spend days choosing a problem and years solving it. The skill says this imbalance limits impact, and it aims to help researchers invest more time in choosing wisely.

To compare candidate ideas, the skill uses two axes. The X-axis is the likelihood of success, and the Y-axis is the impact if the project succeeds. The nine component skills in the framework help move an idea rightward, which makes it more feasible, and upward, which makes it more impactful.

Moving rightward does not mean removing all risk. The skill's "Risk Paradox" tells researchers to befriend risk instead of avoiding it, because a project with no risk amounts to incremental work. There is a limit in the other direction too: a project that needs multiple miracles should be avoided or refined. The balance that the skill recommends is risk that is understood, quantified and manageable.